**Does `write:project_tags` cover everything on the Claude Enterprise project tag endpoints? My job both looks things up and sets values.**

Ask for both scopes. On the project tag endpoints, which are in beta, the scope follows the HTTP method:

| Request | Scope on the Enterprise Admin API key |
|---|---|
| `GET` | `read:project_tags` |
| `POST` | `write:project_tags` |

A job that sends `GET` requests to look things up and `POST` requests to make changes needs `read:project_tags` and `write:project_tags` together. Settle this before the key exists. Your primary owner creates the Enterprise Admin API key in claude.ai, and an Admin API key can't have a scope added afterward, so the request should name every scope that the job needs.